**What the Ultralytics YOLO plugin includes**

The Ultralytics YOLO plugin for Claude contains eight skills, each listed with a description of when to use it. They are `platform-cli`, `yolo`, `yolo-datasets`, `yolo-export`, `yolo-inference`, `yolo-models`, `yolo-training` and `yolo-tuning`. Seven of the names are `yolo` or begin with `yolo-`; the exception, `platform-cli`, is for operating Ultralytics Platform from a terminal, script or app code.